`user_id` is the path parameter of the Claude API's Update User endpoint, which changes a member's organization role. It is a string holding the ID of the User whose role is being updated, and it fills the last segment of `/v1/organizations/users/{user_id}`. User IDs look like `user_01WxYzAbCdEfGhJkMnPqRsTu`, the value shown in the endpoint's example response. In a shell command the ID can come from a variable:

```
https://api.anthropic.com/v1/organizations/users/$USER_ID
```